An associate at a firm that buys small businesses gets figures in whatever shape sellers send them: a spreadsheet from one, an export from another, a few numbers typed into an email from a third. She wants to know whether she must convert everything before running ratios with Claude.

The analyzing-financial-statements skill in Anthropic's claude-cookbooks repository accepts four input formats. Financial data can arrive as CSV with financial line items, as JSON with structured financial statements, as a text description of key financial figures, or as Excel files with financial statements. The spreadsheet fits the Excel option, the export fits if it is CSV or JSON, and the emailed numbers fit as a text description. Whatever the format, the skill requires that the data be accurate.